**Tracking down retried requests**

Network administrator Kwame suspects that some Claude Code requests go out more than once from a branch office with a shaky connection. He has been counting lines in a terminal recording to estimate how often.

Claude Code tracing (beta) records retries on the `claude_code.llm_request` span, which represents one request across its attempts. The `attempt` attribute is the total number of attempts made, so a value above 1 marks a retried request.

The span's identifiers describe only the final attempt. `request_id` is that attempt's API request ID, repeated as `gen_ai.response.id`. `client_request_id` is its client-generated `x-client-request-id`.

For detail on the retries, Kwame opens the span's events. Each retry attempt is also recorded as a `gen_ai.request.attempt` span event, which carries its own `attempt` and `client_request_id` attributes.